# How Claude Is Told to Gather Material for a Common Room Weekly Briefing

The weekly-brief command belongs to the partner-built Common Room plugin in Anthropic's knowledge-work-plugins GitHub repository. Before any briefing is written, the command has Claude find the relevant meetings and then research them. The gathering work runs as follows.

**1. Pull meetings from the calendar.** Claude is instructed to use the calendar connector, which the command file writes as `~~calendar`, to retrieve all external customer-facing meetings in the date range being covered.

**2. Remove internal meetings.** The instruction reads: "Filter out internal meetings — focus on calls with customers, prospects, or partners." Those three kinds of calls are what the briefing is built around.

**3. Ask the user if the connector is missing.** This step applies only when no `~~calendar` connector is available. In that case Claude is to ask the user for a list of their external calls, with three details for each:

- the company name
- the date
- the attendees

**4. Research every external meeting.** Two kinds of research are called for: account research, and contact research on the people attending. The command's wording is "For each external meeting, run account research and contact research on attendees in parallel." The two are therefore meant to run side by side, and they are repeated for every external meeting on the list.